**Installed a stock OpenTelemetry Collector this morning and changed nothing. What stands between it and receiving spans from the Claude API?**

The port. A Collector's OTLP/HTTP receiver listens on port 4318 by default, while the Claude API needs an endpoint that accepts HTTPS on port 443. A default install therefore can't serve as a telemetry destination, which is the configuration that tells the Claude API where to send spans and how to authenticate.

There are two fixes. You can reconfigure the receiver so that it accepts HTTPS on port 443 itself. Alternatively, put a load balancer or reverse proxy in front of the Collector, have it accept HTTPS on 443, and enter that front end's hostname-based URL in the destination.